**A shop owner converting product pictures**

Devon sells ceramics online and wants Claude to help write descriptions from product pictures. His images are a jumble: camera photos saved as JPEG, screenshots saved as PNG, and pictures downloaded from his storefront as WebP. He has been running each WebP file through a converter before sharing it, because he guessed the format would be refused.

He can drop that step. Image upload in Claude supports four formats: JPEG, PNG, GIF and WebP. All three kinds of file in his folder are on that list, so he can attach them to the chat unchanged. If he later finds a picture saved in a format outside those four, saving a copy as JPEG or PNG gives him a file in a supported format.